`canvas.Canvas`, from `reportlab.pdfgen`, is what the research-agent `pdf` skill in anthropics/claude-agent-sdk-demos uses for basic PDF creation. The page size `letter` is imported from `reportlab.lib.pagesizes` and unpacked with `width, height = letter`. On the canvas, `c.drawString` places text at an x and y position such as `height - 100`, `c.line` draws a line, and `c.save()` writes the file.

```python
from reportlab.lib.pagesizes import letter
from reportlab.pdfgen import canvas

c = canvas.Canvas("hello.pdf", pagesize=letter)
width, height = letter

c.drawString(100, height - 100, "Hello World!")
c.drawString(100, height - 120, "This is a PDF created with reportlab")
c.line(100, height - 140, 400, height - 140)
c.save()
```